**Declaring typed, mandatory parameters for a Claude tool**

How does a developer state that a year is a whole number and must be supplied? For a client-side tool in the Claude API, one executed by the application, the parameter gets `"type": "integer"` and a `description` under `properties`, and its name is added to `required`. Both keys belong to an object marked `"type": "object"`, shown here in Python:

```python
schema = {
    "type": "object",
    "properties": {
        "year": {
            "type": "integer",
            "description": "The year the vehicle was manufactured.",
        },
    },
    "required": ["year"],
}
```

That object becomes the tool's `input_schema`, one of three fields in the definition along with `name` and `description`.